"Request more seats" is the control an admin clicks to ask for a higher seat limit in a Claude for Teachers organization. It is found at Organization settings > Members. The organization starts with a limit of 500 seats. Before starting the migration of existing accounts, the admin should make sure there are enough seats for everyone expected to migrate.